# Troubleshooting: Claude's answer doesn't fit my research

These entries follow the guidance on context in the Claude Academy course AI Fluency for Scientists (beta). Context is the material Claude reads before it replies.

## Symptom: the results miss what you actually do

**Likely cause:** too little context. Take the description "I'm a biologist and my work focuses on cancer." The word "cancer" could refer to screening, drug discovery or bench research. Claude can't tell which is meant, so the most helpful information may not surface.

**Fix:** add the detail that Claude needs to decide what is relevant to your work.

## Symptom: the results are too narrow

**Likely cause:** too much context. Claude gives weight to every detail in a prompt, so extra information can bias it. The course's over-detailed example specifies 12 patient-derived organoid lines, imaging every 6 hours, a spinning-disk confocal and CellProfiler, and then adds the writer's own opinion that deep-learning segmentation is where AI would help most.

**Fix:** remove details the task doesn't require, such as counts, intervals, instruments, software names and your own guess at the answer.

## Symptom: Claude doesn't know what you explained in an earlier chat

**Likely cause:** memory is off. A new chat starts with nothing from your earlier chats unless memory is on.

**Fix:** give the background again in your message or in an attached file.

## Deciding how much to add or cut

Aim for the smallest amount of context that lets Claude do the task well, meaning enough to judge relevance and not so much that the answer is biased. Finding that amount takes judgment, which gets better over time.